Managing an entire Claude Console organization from a program takes a key that nobody but an admin can create. The same type of key can read activity records, known as the Activity Feed, through the Compliance API when the key's creation came after the Compliance API was turned on. This credential is the Console Admin API key, distinct from the Developer API keys that call Claude.